**Q: How do I tell my Claude Code workflow is waiting on my usage limit and not simply stuck? And can I close the Desktop app in the meantime?**

While a dynamic workflow run waits for your claude.ai usage limit to reset, two places show the reset time: the run's progress line in the task panel and the `/workflows` header. In the Desktop Code tab, you see `Paused at usage limit`. Leave the app open, because the run needs it open to continue. This waiting behavior requires Claude Code v2.1.271 or later, or v2.1.319 or later in the Code tab, and applies only to runs that meet the conditions for pausing; otherwise the affected agents fail.